# Design note: caching in a shared MCP gateway

A gateway that sits between many users and a Model Context Protocol (MCP) server can cache results under the rules of specification version 2026-07-28. Each cacheable result states its `cacheScope`, the field that controls who may cache it, and its `ttlMs`, the freshness period in milliseconds.

**One shared store for `"public"`.** This value means the response has no user-specific data. A shared gateway, like any client or caching proxy, MAY store it and serve it to any user. Lists of tools, prompts and resource templates suit this scope when they are identical for everyone.

**One store per authorization context for `"private"`.** Such responses hold private data that is not meant to pass between callers. Typical cases are `resources/read` results that depend on the authenticated user and lists filtered per user. Reuse within the same authorization context is allowed, but caches MUST NOT cross contexts. Two different access tokens need two different caches.

**No store for multi round-trip retries.** A request carrying `inputResponses` or `requestState` is a retry through the multi round-trip requests mechanism. Its result MUST NOT be cached, since it depends on inputs that the cache key (the method plus result-affecting parameters) does not capture.

**Departures from the TTL.** MCP gives clients latitude in two directions, and this design uses both. An entry MAY be re-fetched before expiry when there is reason to think the data changed, for example after a tool call unexpectedly reports that the method was not found or the parameters were invalid. A stale entry MAY be served when re-fetching hits errors such as server downtime or network issues.